A consultant joining a new client project saw a teammate's chat message that read, "Grab the four-letter plugin for our agent files before Monday." She had no idea what the letters meant or where to find the thing, and she wanted to know before asking a question that might sound obvious.

The plugin is ADLC, and it is listed among the plugins in the Claude marketplace on claude.com, at https://claude.com/marketplace/plugins/adlc. The letters stand for Agent Development Life Cycle, and the listing gives the full name as "Agentforce Agent Development Life Cycle." The name fits the description on the listing, which covers the working life of `.agent` files from authoring through optimizing. Opening that marketplace address takes her to the ADLC listing.